Access to audio, video and chat in a Zoom Windows Meeting SDK app has a timing rule: the controllers should be fetched from the meeting service only once the app is in the meeting, which the SDK reports as `MEETING_STATUS_INMEETING`. The Zoom plugin's authentication guide in `anthropics/knowledge-work-plugins` gathers the getter calls into one helper and invokes it from that status case of the meeting listener. The helper is `SetupControllers()`:

```cpp
// Call this ONLY after MEETING_STATUS_INMEETING
void SetupControllers() {
    IMeetingAudioController* audioCtrl = g_meetingService->GetMeetingAudioController();
    IMeetingVideoController* videoCtrl = g_meetingService->GetMeetingVideoController();
    IMeetingChatController* chatCtrl = g_meetingService->GetMeetingChatController();
}
```